**Q: I use AI assistants every day and honestly I just paste in whatever they need from other tabs. What problem is Anthropic saying the Model Context Protocol fixes?**

Anthropic made its case in the article "What is Model Context Protocol? Connect AI to your world", dated October 31, 2025. It argued that AI models are only as good as the context provided to them, and that an assistant like Claude is limited when it can't access the data or tools it needs. The article named your habit as the typical workaround: copying and pasting context between tabs while editing a Google Drive document, replying to a Slack thread or updating code in an IDE. It called that process slow and manual, said it risks leaving out important context, and presented the Model Context Protocol (MCP) as the solution.